**Q: A teammate told me the Claude Console theme is just a two-way toggle between light and dark. Is that right, or is there anything else to choose from?**

Your teammate missed one. The Claude Console has three color mode options, not two: System, Light, and Dark. All three are listed under the setting called Appearance, which controls the Console's color mode. To see them, log in to your Console account and open platform.claude.com/settings/general. From there, select System, Light, or Dark under Appearance, whichever you prefer.